Claude's effort levels are the values listed on the Effort documentation page, and no hidden level sits above them. An orchestration mode, a session switch built on the Claude API that makes parallel subagent fan-out the default, therefore runs on one of those listed values, such as `xhigh`. Its added thoroughness is built from that value plus mode reminders sent as mid-conversation system messages (on models and platforms that support them) and standing consent written into the orchestration tool's description.